Settings for a robotics club's coding helper are scattered: the model name lives in one script, the instructions in a text file, and the tool list in a wiki page. The mentor wants one definition of what the helper is.

In Claude Managed Agents (beta), that definition is the agent, made up of the model, system prompt, tools, MCP servers, and skills. Where it runs is configured separately, as an environment. With the Python SDK, the mentor creates an agent that sets a model, system prompt, and tools:

```python
from anthropic import Anthropic

client = Anthropic()

agent = client.beta.agents.create(
    name="Robotics Club Helper",
    model="claude-opus-5-6",
    system="You are a helpful coding assistant. Write clean, well-documented code.",
    tools=[
        {
            "type": "agent_toolset_20260401",
            "configs": [
                {"name": "web_search", "enabled": False},
                {"name": "web_fetch", "enabled": False},
            ],
        },
    ],
)

print(f"Agent ID: {agent.id}, version: {agent.version}")
```

The returned object has an `id` and a `version`.